# Worked example: taking a change to a GitLab merge request with Claude Code 2.1.260

A developer works in a GitLab repository with Claude Code 2.1.260 in fullscreen mode.

**Watching the edits.** She types `/diff`, which toggles the diff panel added in 2.1.260. It opens beside the conversation and shows her uncommitted changes as Claude edits. When the transcript gets crowded she presses `ctrl+l` (`cmd+k` does the same). Since 2.1.260 this clears the fullscreen transcript view like a terminal `clear`, and she can scroll up to see earlier messages.

**Running her own command.** Strict sandbox mode (`sandbox.allowUnsandboxedCommands: false`) is on. She enters `npm run build` at the `!` bash-mode prompt, and it runs outside the sandbox, because 2.1.260 treats commands typed there like commands typed into her own terminal.

**Requesting a review.** She runs `/ultrareview`. The cloud review takes 40 minutes. Earlier versions waited 30 minutes, but 2.1.260 waits up to 45, for `claude ultrareview` as well.

**Opening the merge request.** Claude runs `glab mr create`. Recognition of this command arrived in 2.1.259, together with `merge`, `close`, `reopen`, `note` and `update`. The collapsed tool summary shows the merge request as `MR !N`, and the MR badge in the footer refreshes.

**Trying an installer.** She runs `/install-github-app`. Inside a GitLab repository, the command has since 2.1.259 explained that it is GitHub-only and pointed to the GitLab CI/CD docs.